**Q: Hi! I keep hitting an odd glitch in Claude Code and I'm wondering if it's just me. Is there somewhere to see known problems? Also, I'm never sure what features the thing even has.**

For known issues, check the Claude Code GitHub repository at https://github.com/anthropics/claude-code and see whether your glitch appears there.

For the second part, you can ask Claude directly about its capabilities and features. A plain question about what it can do is enough.

If the repository doesn't mention your problem, run `/doctor` inside Claude Code for a setup checkup, and use the `/feedback` command to report the problem directly to Anthropic.